A self-hosted Claude Managed Agents server keeps vault credentials in its database until you name a secret manager for them. Four managers are supported: AWS Secrets Manager (`aws_secrets_manager`), Google Cloud's secret manager (`gcp_secret_manager`), Azure Key Vault (`azure_key_vault`) and HashiCorp Vault (`hashicorp_vault`). Put one of those values in `secret_store.type` in the server's YAML settings file. The matching environment variable is named `CMA_SECRET_STORE__TYPE`.